The Claude in Chrome side panel operates as a Claude Cowork session for people on Pro, Max, Ultra, and Team plans. Enterprise is handled differently: an owner or admin has to turn on two things for the organization, Claude in Chrome and Cowork in the cloud. Before both are enabled, Enterprise users get the classic side panel experience rather than the Cowork one.